**A reply to a developer whose stack has no Python**

You wrote that your Claude application needs text embeddings, that you are evaluating Voyage AI by MongoDB, and that nothing in your stack runs Python. The `voyageai` Python package is optional, and three other routes exist.

If any of your services use TypeScript, Voyage AI maintains an official client for it. When your credential is a model API key from MongoDB Atlas, give the client's `environment` option the value `https://ai.mongodb.com/v1`.

For other languages, call the Atlas Embedding and Reranking API directly, with no SDK involved. The address for embeddings is `https://ai.mongodb.com/v1/embeddings`. Find out first whether your Atlas key is scoped to a geography, because such keys use that geography's endpoint in place of `ai.mongodb.com`. The request needs two headers, where `$VOYAGE_API_KEY` stands for your key:

```text
Authorization: Bearer $VOYAGE_API_KEY
Content-Type: application/json
```

A JSON body for embedding two product descriptions looks like this:

```json
{
  "input": ["Waterproof hiking boots", "Ceramic pour-over kettle"],
  "model": "voyage-4",
  "input_type": "document"
}
```

Here `input` carries the strings, `model` selects `voyage-4`, and `input_type` marks the strings as documents to be retrieved.

The third route is AWS Marketplace, where Voyage AI models are available through MongoDB's seller profile. The steps for deploying them from there are in MongoDB's documentation.